With several hosts running a Claude Enterprise MCP tunnel under Docker Compose, the first host is where you go to learn which certificate authority (CA) the install uses. Change into the deployment directory there (on a single-host setup, that host's deployment directory) and pipe the CA file into `openssl`. This holds from release 3.0.0 onward, as long as the install isn't using your own server certificate. The file is `data/ca.crt`, read with `sudo`:

```bash
sudo cat data/ca.crt | openssl x509 -noout -fingerprint -sha256 | cut -d= -f2 | tr -d : | tr A-F a-f
```